**Lindy: what the platform is**

Lindy is an AI-powered automation platform and a Claude Platform customer profiled in an Anthropic case study. Businesses use Lindy to create AI agents that work alongside their human teams. The agents automate repetitive tasks, which leaves people free to focus on strategic and creative work. Lindy implemented Claude Sonnet 3.5 as the default model for these agents.